# How to Prepare a Contribution Under the Anthropic Terraform Project's CLA

These steps follow the Individual Contributor License Agreement (CLA) v2.2 for the Anthropic Terraform project.

**1. Read the agreement and sign it.** The text is in `CLA.md` in the `anthropics/terraform-provider-anthropic` GitHub repository. Anthropic, PBC, which owns and manages the project, must have a signed CLA on file from each contributor to clarify the intellectual property license that comes with contributions.

**2. Note the time span.** The terms reach your future contributions as well as your present ones. Anthropic's commitment in return is not to use them in a way contrary to the public benefit or inconsistent with its bylaws in effect when the contribution is made.

**3. Check your employer's rights.** In section 4 you represent that you are legally entitled to grant the license. If your employer has rights to intellectual property you create that includes your contributions, you represent one of three things: you have permission to contribute on the employer's behalf, the employer has waived those rights for your contributions, or the employer has executed a separate Corporate CLA with Anthropic, PBC.

**4. Confirm authorship and disclose restrictions.** Section 5 has you represent that each contribution is your original creation, with section 7 covering submissions on behalf of others. Include complete details of any associated third-party license or other restriction that you are personally aware of, such as related patents and trademarks.

**5. Label anything you want excluded.** Electronic, verbal and written communication to Anthropic or its representatives counts as "submitted," including on mailing lists, source code control systems and issue trackers managed by or for Anthropic to discuss and improve its products. To exclude a communication, mark it conspicuously or otherwise designate it in writing as "Not a Contribution."